**What can fail the earlier-turns check on Claude Opus 5.6**

The earlier-turns check is the Claude API's test that the system prompt, tools, and messages before a returned thinking block are unchanged. On Claude Opus 5.6, two less obvious events can fail it: leaving an empty thinking block out of the history, and a change in an MCP server's tool list. A failed Messages API request returns a 400 error by default. When a fix changes your system prompt or tools, apply it in new conversations so that earlier turns aren't edited.